**Sign-in callback rejected because of its referrer in Claude Desktop on 3P**

During gateway sign-in, Claude Desktop on third-party (3P) may reject the callback when its referrer is a host other than that of the authorization URL. Look in the app log, which records the host that was rejected. To allow it, append the hostname, separated from any others by a space, to `additionalRedirectReferrerHosts` in the deprecated, still functional `inferenceGatewayOidc` object.